Claude Cowork's early enterprise adopters often wanted to roll it out more broadly after seeing it take hold in one team, Anthropic said on April 9, 2026. Wider rollout opened questions about who gets access, how to manage spend, and how to see what is happening across teams. Anthropic's stated view was that deploying agents with Cowork's capabilities across an organization requires governance and visibility for admin teams.